Fuzzy matching for slash commands was listed in two Claude Code releases, versions 0.2.21 and 0.2.26, both dated April 2, 2025. Slash commands are the commands typed with a leading `/`, and fuzzy matching finds them from approximate rather than exact text. It was the only change noted for 0.2.21, while 0.2.26 also added `/approved-tools` and a word-level diff display.